A coding specialist at a health plan opens two incoming requests. One has a mistyped procedure code, and the other lists a diagnosis code that doesn't validate. He asks what the AI reviewer will do with each.

The Prior Authorization Review Skill from Anthropic's anthropics/healthcare GitHub repository answers from its `references/rubric.md` file. Under Lenient Mode, the default policy, both cases get a PENDING recommendation, with different follow-up requests. Invalid CPT/HCPCS codes, as in the first request, lead to a request for code clarification or a corrected submission. Invalid ICD-10 codes, as in the second, lead to a request for diagnosis code clarification. Code validation is the second step in the rubric's order, after provider verification. Neither error produces a denial in Lenient Mode, whose aim is to request additional information instead of denying.